After signing several national retailers, a parcel locker network expects far more support traffic than its current setup was built for. Today a timed job fetches new tickets and has Claude classify them. The architect wonders whether that design should survive the expansion.

When web scalability matters for a Claude ticket router, the push-based approach has the advantage over scheduled pulling. In push-based routing, the support ticket system sends a webhook event to a routing service, and that service classifies the intent and routes the ticket. The existing timed job is the pull-based approach, whose strength is that it is easier to implement.

Moving to webhooks has a cost, since the company needs to expose a public endpoint. The architect should also check what APIs the ticketing system provides, because the choice between push and pull depends on them. Either way, the routing script stays wrapped in a service.